# Decision guide: reorder, relocate or drop content that precedes a late tool result

Use this guide when a Claude Messages API request with async tools fails with `` `tool_result` blocks must come before other content ``. A late result is a `tool_result` block sent for a call that was first answered with `status: "running"`. "Other content" means blocks such as text or images.

One question selects the fix: where does the other content sit relative to the late result?

| Position of the other content | What to change |
|---|---|
| In the `user` message that also carries the late result | Move that message's `tool_result` blocks ahead of the content. |
| In its own `user` message, immediately before the late result | Move the content after the results, or drop it. |

## If the blocks share a message

Reordering is enough. A message arranged as text, result, result becomes result, result, text. Move all of the message's `tool_result` blocks forward, and keep the text or image behind them.

## If the content has a message to itself

Two options are valid, and the choice depends on whether Claude should still see the content.

- **Claude needs it.** An example is a question that the user typed while the tool was still working. Place it after the results.
- **Claude doesn't need it.** An example is a filler line that the application inserted to announce the tool output. Remove it from `messages`.

## An option to rule out

A developer in the first situation may be tempted to lift the text out of the message and put it in a new `user` message just before the results. That edit only turns the first situation into the second. Consecutive `user` messages are merged by the API, so the text still counts as coming before the late result, and the same error returns.